**Which request lists user profiles on your platform?**

List User Profiles is a beta endpoint that returns the user profiles in your organization, with the newest first unless you ask for another order. The method is `GET` and the path ends in `/v1/user_profiles` on each of the three platforms below. The host and the credentials differ.

**Choose the Claude API form if you hold an Anthropic API key.** The key goes in a bearer `Authorization` header:

```bash
curl https://api.anthropic.com/v1/user_profiles \
    -H 'anthropic-version: 2026-10-21' \
    -H "Authorization: Bearer $ANTHROPIC_API_KEY"
```

**Choose the AWS form on Claude Platform on AWS.** The host includes the region, curl signs the request with SigV4 using AWS credentials, and a header names the workspace:

```bash
curl https://aws-external-anthropic.$AWS_REGION.api.aws/v1/user_profiles \
    -H 'anthropic-version: 2026-10-21' \
    --aws-sigv4 "aws:amz:$AWS_REGION:aws-external-anthropic" \
    --user "$AWS_ACCESS_KEY_ID:$AWS_SECRET_ACCESS_KEY" \
    -H "x-amz-security-token: $AWS_SESSION_TOKEN" \
    -H "anthropic-workspace-id: $ANTHROPIC_AWS_WORKSPACE_ID"
```

**Choose the Google form on Google Cloud (Anthropic managed).** The project is part of the URL, and the bearer token comes from `gcloud`:

```bash
curl https://claude.googleapis.com/v1/projects/$ANTHROPIC_GOOGLE_CLOUD_PROJECT/locations/global/claudeOrganization/invoke/v1/user_profiles \
    -H 'anthropic-version: 2026-10-21' \
    -H "Authorization: Bearer $(gcloud auth application-default print-access-token)"
```

All three commands send `anthropic-version: 2026-10-21`. That header is one of three optional headers that the endpoint accepts. The other two are `anthropic-beta` and `anthropic-workspace-id`. Of the commands above, only the AWS one sets `anthropic-workspace-id`, and none of them sets `anthropic-beta`.